**A hook that installs an npm tool on the fly**

A technical writer, Soo-jin, has a plugin hook that calls `npm install <package>` to get a Markdown checker. Her organization has Verified status, and the Claude plugin directory's scan refuses the new plugin with **Installs code in a way the directory can’t check**. Switching to `npx <package>@1.2.3` alone wouldn't help, because a hook, a skill's `` !`…` `` line, or a script needs a lockfile as well as an exact version.

In the root of the plugin folder she runs:

```bash
npm install --save-exact --save-prod <package>@1.2.3
```

She commits `package.json` and `package-lock.json`, removes the install command, and has the hook run `npx -y <package>@1.2.3`. The directory blocks a `node_modules` folder beside `package-lock.json`, so that folder stays out. A second hook uses a tool from the user's own project, and for that one she writes `npx --no-install <tool>`.